Surveys are a Claude feature, in beta for Enterprise plans, that lets an organization's admins put short questions to users inside the product about how they are using Claude. The answers are aggregated and reviewed in the Admin console, where surveys sit in the Analytics section. They complement usage analytics: those show how much a team uses Claude, whereas surveys report what people are doing with it and what is getting in their way. Organizations using customer-managed encryption keys (CMEK) can't use surveys during the beta.